A `uprof_` ID identifies an end customer's user profile on the Claude API, and it belongs in your own customer record. The reason to keep it is that the call which issues it lacks idempotency, so it isn't something to repeat whenever the ID is needed. Register the customer a single time and reuse the stored value afterward. The issuing endpoint is `POST /v1/user_profiles`, available as `client.user_profiles.create` in Python and `client.userProfiles.create` in TypeScript.